An astronomy club's observing planner asks permission properly before running the club's own `reserve_telescope` function. When one of the agent's built-in tools pauses for approval, no prompt ever shows. The agent runs on Claude Managed Agents (beta) under the `auto` permission policy, where a call can pause for approval.

The client is the simple Python streaming loop for custom tools, and its approval handling sits inside one event type:

```python
case "agent.custom_tool_use":
    match event.evaluated_permission:
        case "ask":
            approved = approved_by_user(event.name, event.input)
```

That `ask` branch covers only custom tool calls. Built-in tools and MCP tools arrive as `agent.tool_use` and `agent.mcp_tool_use` events, so they need their own `ask` branch added to the loop, one that prompts the person and answers the paused call. When nobody is watching the run, answer `deny`; never answer `allow` to every paused call.